# How to run a provisional privacy triage in claude-for-legal

The `use-case-triage` skill in the privacy-legal plugin of Anthropic's claude-for-legal repository decides whether a data processing activity needs a privacy impact assessment (PIA). It normally relies on a configured practice profile, but it can be tried without one.

**1. Invoke the skill.**

```
/privacy-legal:use-case-triage "New feature that uses behavioral data to personalize content recommendations"
```

**2. Say "provisional."** Triage then runs on generic defaults: middle risk appetite, lawyer role, US jurisdiction (CCPA plus common federal sectoral baselines) and no playbook. Without a playbook, the classification comes from general privacy-law principles instead of your configured commitments.

**3. Answer the clarifying questions.** "New feature" and "data processing activity" are too thin to triage accurately, so Step 1 directs Claude to ask before classifying a vague description. Be ready to state:

- the categories of data collected or processed
- the data subjects: customers, employees or third parties
- the purpose
- whether this is new collection or repurposing of data you already hold
- whether a third-party vendor is involved, and whether it is new or existing
- whether automated decision-making affects anyone
- whether deployment is internal only, customer-facing or public

**4. Look for the tags.** The skill has Claude mark the reviewer note and every finding block `[PROVISIONAL]`, then close with a note that the run used default assumptions.

**5. Configure the profile.** That closing note points to `/privacy-legal:cold-start-interview`, a 2-minute setup for output calibrated to your regulatory footprint, privacy policy commitments and risk appetite. Step 2 of triage applies your own trigger criteria, found under `## PIA house style` in `~/.claude/plugins/config/claude-for-legal/privacy-legal/CLAUDE.md`. A met house trigger means PIA REQUIRED at minimum. An unmet one sends Claude on to Step 3, the mandatory assessment check, before it may conclude PROCEED.